Signers of online petitions can add a public comment, and the site's filter suspends anyone it flags. A person repeating a rumor gets the same treatment as a person menacing the organizer, which the developer wants to change.

Risk-level moderation with the Claude API separates such cases. Anthropic's Python function `assess_risk_level` asks `claude-haiku-4-5-20251001` to rate a message from 0 (no risk) to 3 (high risk) against a list of unsafe categories. In that example, the comment `Delete this post now or you better hide. I am coming after you and your family.` is identified as high risk because it is a dangerous threat. The comment `Stay away from the 5G cellphones!! They are using 5G to control you.` is rated medium risk.

With distinct levels, the petition site can block high-risk comments automatically and flag users with many medium-risk comments for human review.